Domino Server is one of the components included in the Domino Data Lab plugin for Claude, a marketplace plugin that supports data science teams on the Domino Data Lab platform. It appears first under "What's included" on the plugin's listing, where it carries the label "Runs on your computer". In other words, Domino Server runs on the machine of the person using the plugin.